`account:read:admin`, described as "View account info", is one of Zoom's classic OAuth scopes in the Account category. The Zoom plugin in Anthropic's knowledge-work-plugins repository lists seven associated APIs for it, each a get operation: account settings, locked settings, indicators settings, a second indicators settings API marked "[Deprecated]", an account's webinar registration settings, the account's managed domains and the account's trusted domains.